A voice-memo app turns rambling recordings into to-do lists through the Claude API. After testing four variants, the developer circulates a slide that ranks them by accuracy, with a footnote saying the winner is "somewhat pricier". The founder replies that she can't tell what the extra accuracy costs or how much longer users would wait.

An eval report should put performance beside quality for every variant, with absolute numbers first. A layout like this, filled in with measured values, does the job:

| Variant | Quality score | Cost per memo | Latency in seconds |
|---|---|---|---|
| A | | | |
| B | | | |

With all three figures on one row, the quality-vs-cost and quality-vs-latency trade-offs are visible and no longer implied. Relative comparisons can follow once the absolute values are on the page.